Every version of a garden center's plant-care plugin suddenly shows the same error in the developer's listing, including versions that cleared their checks earlier. His finger is on the upload command.

He should hold off. In the Plugins API on Claude Platform, a content scan with `status` of `errored` and `reason` of `scan_unavailable` can mean two different things: the scan could not run, or its result is unavailable at the moment. The unavailable result has to be checked before anything else is done.

His listing is consistent with the second meaning. When scan results are unavailable, every scanned version in the response reads `scan_unavailable`, even one whose scan is `completed`. The check begins by reading the version again after a few minutes, and if the result has changed, he acts on the new one. Requests that send the `ce-plugins-2026-09-01` beta see the value spelled with hyphens.